**I'm mapping Claude Managed Agents events to badges on a status dashboard. What should "running", "rescheduled" and "error" each mean?**

Here is what each event reports:

- `session.status_running`: the session has started running and the agent is actively doing work. A "working" badge fits.
- `session.status_rescheduled`: a retryable error occurred and the session is (re)scheduling, ready to be picked up by the orchestration system. Label it "retrying" or similar, since it describes a session waiting to be picked up.
- `session.error`: an error occurred during processing.

Note the naming: `session.error` has no `status_` part, so a handler matching only `session.status_` types will skip it. The event for a session that has ended for good is a different one, `session.status_terminated`.